# Field reference: `programs.efs` and `policy_attestations` on a user profile

Platforms that offer Enterprise Frontier Safeguards (EFS) to their customers read two fields on a customer's user profile. One holds the customer's EFS status. The other shows the mark, which is the platform's record that the customer is eligible.

| Field | Default name | C#, Go | Java, PHP |
| --- | --- | --- | --- |
| EFS status | `programs.efs` | `Programs.Efs` | `programs.efs` |
| Mark | `policy_attestations` | `PolicyAttestations` | `policyAttestations` |

**An empty status.** The status is `null` when your organization isn't set up for programs, or when the customer isn't marked as eligible. Python and Rust express this as `None`, Ruby as `nil`, and Java as `Optional.empty()`. The empty value carries no information about whether Anthropic declined the user profile. A decline on a marked user profile normally reads `rejected`.

**Betas affect each field differently.**

- For the status, leave betas out. Some betas whose names start with `user-profiles-` omit `programs` (`Programs` in C# and Go). When a status is unexpectedly empty, the first step is to retrieve the individual user profile again with none of those betas.
- For the mark, add a beta. Retrieve the user profile with `platform-efs-attestation-2026-11-05`. Without it, `policy_attestations` might be empty, so that response can't confirm a mark.

**The `unspecified` type.** A mark that was made in the Claude Console might have the type `unspecified`. Such a mark still counts, so code that reads attestations shouldn't discard it.